A backend engineer, Rosa, keeps two terminal windows open. One runs Claude Code against Mantle, the Amazon Bedrock endpoint with the native Anthropic API shape. The other uses the Amazon Bedrock Invoke API, because a model she depends on isn't among those available to her on Mantle.

One session can do both jobs, provided that she connects without a gateway. She sets the two provider variables together:

```bash
export CLAUDE_CODE_USE_BEDROCK=1
export CLAUDE_CODE_USE_MANTLE=1
```

Claude Code then picks the route from the model ID. An ID that matches the Mantle format, meaning an `anthropic.` prefix with no version suffix such as `anthropic.claude-sonnet-5`, is sent to Mantle. Every other model ID goes to the Invoke API.

To confirm the setup, Rosa runs `/status`, which shows `Amazon Bedrock + Amazon Bedrock (Mantle)` when both providers are active.